**Parsing responses: can `role` vary, and is `stop_details` always filled in?**

I'm writing a parser for beta Messages API responses (`POST /v1/messages`) and want to know which fields I need to guard against.

**Answer:** The `role` field needs no guard. It is the conversational role of the generated message, and its value is always `"assistant"`. The `stop_details` field does need a null check. It gives structured information about why the model's output stopped, such as the details of a refusal, and it is `null` whenever the `stop_reason` has no additional detail to report. Have your parser treat a `null` `stop_details` as a valid response with nothing to add beyond `stop_reason`, and read the nested fields only when an object is present.